# Worked example: sharing and isolating baskets with MCP state handles

An agent orchestrator directs two agents that shop through one Model Context Protocol (MCP) server. The server follows the explicit state handle pattern of SEP-2567, the Final MCP proposal created on 2026-03-11. A state handle is an identifier that the server creates for a piece of state. Here the server does not scope a cart to a session. It exposes these tools:

```text
create_basket()            -> returns basket_id
add_item(basket_id, ...)
```

**Case 1: one shared basket.** The orchestrator wants both agents to contribute to a single purchase. `create_basket()` is called once, and the returned `basket_id` is given to both agents. Each passes that value to `add_item(basket_id, ...)`, so their items go to the same basket.

**Case 2: two isolated baskets.** The orchestrator wants the agents to build competing selections. `create_basket()` is called twice, and each agent works with its own `basket_id`.

The server's tools are identical in both cases. SEP-2567 describes this outcome directly: the model decides what is shared and what is isolated, and orchestrators can share application state or not, as needed. It also lists a further gain, which is that list endpoints such as `tools/list` become cacheable across what used to be session boundaries.

**What the protocol knows about `basket_id`.** MCP has no special construct for it. SEP-2567 gives handles neither a schema nor a wire format, because they are a tool-design pattern. The change to the protocol is the removal of sessions, and handles are what remains for expressing cross-call state.

SEP-2567 preserves the design as accepted. The current MCP specification and its changelog hold the authoritative requirements.